**Where approval is recorded for a repeat part**

A repeat part, like any line that has a routing for the current revision, has no geometry estimate, yet it cannot be priced without an estimator's approval. Claude presents the tolerance reading and the operation list that pricing would rest on, then waits for a yes. That yes is written to `gates_passed` on the intake form, since there is no estimate to attach it to. The stop in question is Gate 3 in `rfq-to-quote`, the quoting skill from the Claude for Manufacturing plugin.